# Resources in the Model Context Protocol

The Model Context Protocol (MCP) is an open standard, and a resource is one of the things an MCP server can offer. A resource is data that the server exposes so that an application can place it straight into a prompt for a model such as Claude. The information reaches the model as part of the prompt, and no tool call is needed to get it.

That difference is the main reason to use resources. Because Claude receives the document content directly in the prompt, the tool calls that would otherwise be needed to access it are eliminated. Interactions become faster and more efficient as a result.

Defining resources on a server is only half of the arrangement, since something has to ask for them and put them to use. That job belongs to the MCP client. The client sits between the application and the MCP server as a bridge: it carries the communication in both directions and parses the data that comes back.

The exchange itself consists of two messages. Each resource is identified by a URI, and the client sends a ReadResourceRequest that names the URI it wants. The server answers with a ReadResourceResult. On a server that holds documents, for instance, a ReadResourceRequest for `docs://documents` produces a ReadResourceResult containing the names of the documents.

Once the result has been parsed, the application decides what to do with it, such as including the content in the prompt it sends to Claude.